**One script or two for wrapping an MCP server, and which key goes where?**

Two pieces, each with its own credential. Exposing an MCP server's tools as custom tools in Claude Managed Agents (beta) works like this:

1. **Declare.** A script lists the server's tools and declares them on the agent. It authenticates with your Claude API key (`ANTHROPIC_API_KEY`), so run it wherever you create agents and not on the worker host.
2. **Serve.** The self-hosted sandbox worker connects to the same MCP server and serves those tools. It authenticates with the environment key, which authorizes posting custom tool results.

The split keeps your Claude API key off the worker host. One exception applies: on Claude Models on Google Cloud (Anthropic managed), you write your own worker, and it uses Google Cloud credentials instead of the environment key.